**Q: Am I right that capitalization matters when my Claude skill refers to an MCP tool by name?**

You are. Anthropic's "The Complete Guide to Building Skills for Claude" states that tool names are case-sensitive. MCP tools are the named operations that a skill tells Claude to call through an MCP server, such as `create_customer` in one of the guide's examples.

Verifying tool names is one item in the guide's checklist for a skill that loads but whose MCP calls fail. Confirm that the skill references the correct MCP tool names, and check them against the MCP server's documentation, matching upper and lower case exactly as the documentation writes them.